A data manager is scheduling the day the trial's database gets frozen and treatment assignments are revealed. The statistician mentions that a separate document detailing the analyses is still unfinished.

The NIH/FDA protocol template in Anthropic's clinical-trial-protocol skill (anthropics/healthcare repository) sets the order in Section 9, "Statistical Considerations": a formal Statistical Analysis Plan (SAP) should be completed prior to database lock and unblinding of the study data. The SAP therefore goes on the schedule ahead of both steps.

The template also asks the protocol to state whether there will be a formal SAP. Such a plan generally includes additional statistical analysis detail, for example more detail of analysis populations and a summary of statistical strategies. If a separate SAP will be developed, the statistical subsections of the protocol can be summarized.